A newly proposed brand name, a question about whether a trademark is available, a request to run a knockout search, or an assessment of likelihood-of-confusion factors before a full professional search has been done: these are the intended triggers for one skill in Anthropic's anthropics/claude-for-legal GitHub repository. That skill is `clearance`, part of the `ip-legal` IP Counsel plugin, and it handles such requests as a triage that flags issues without declaring a mark clear.